**What's the actual harm if two customers share one EFS workspace, one after the other?**

The second customer's safety data goes to the first customer's bucket and key. On Claude Platform, a workspace with Enterprise Frontier Safeguards (EFS) that is linked to a customer, through that customer's user profile, keeps that link: you can't change the workspace's customer, and you can't remove it.

So if Example Co leaves and you start sending another company's traffic through Example Co's workspace and user profile, that company's safety data lands in storage that Example Co holds, under a key that Example Co controls. Never reuse the workspace and its user profile for another customer. Onboard the new customer and create a workspace linked to them.